Writing a help article for sellers, a developer at a product-photo description service drafts the line "Anthropic can never erase a file version from your bucket for good." The sentence is right for one folder and wrong for another. In a customer-held Amazon S3 bucket set up for Claude Platform's Enterprise Frontier Safeguards (EFS), retained data goes under `slab/` and `media/`, with matching folders under `safeguards-data/`.

For media, the role `anthropic-efs-${RoleDigest}-media-erasure` holds `s3:DeleteObjectVersion` on `media/` and `safeguards-data/media/`, so those versions can be hard-deleted. `RoleDigest` is the 20-character value that makes the stack's role names its own.

For slab, the bucket policy denies `s3:DeleteObjectVersion` on `slab/` and `safeguards-data/slab/` with `Principal: "*"`, which covers Anthropic and the bucket's owner alike. Slab versions still do not last forever: the lifecycle rules remove them, expiring noncurrent versions after 3 days.